The Eulerian Marketing Platform MCP, a Claude marketplace integration for Eulerian Technologies accounts, has an area called Collect & Tracking Configuration. Its listing says that Claude can manage the full tracking setup there. That setup takes in campaigns, publishers, products, goals, funnels, profiles, sections, labels and custom parameters. It also includes SEM accounts, SEM campaigns and SEM creatives, along with websites and tracking hostnames.